**Looking up the digest `sha256:0a37c8cd…` in MCP tunnel releases**

You may meet this value while working with a Claude Enterprise MCP tunnel:

```
sha256:0a37c8cdadc366611c92db24d0c13bb616484d036acf7454b1d275fe9d92aa17
```

It belongs to neither the proxy image nor the tunnel client image. Among the three components of release 3.0.0, published December 15, 2026, it identifies the Helm chart, whose name is `tunnel` and whose version is `3.0.0`.